**I believe BlackRock Advisor Center for Claude has separate tools for household portfolios. Have I got that right?**

Yes. The connector's listing names three household portfolio tools: `create_household_portfolio`, `clone_household_portfolio`, and `list_household_portfolios`. They sit alongside four portfolio tools without the household label, which are `create_portfolio`, `clone_portfolio`, `get_portfolio`, and `list_portfolios`. The create, clone, and list names therefore appear in both sets, while `get_portfolio` has no household-named counterpart on the list. BlackRock Advisor Center also includes two model tools, `get_model` and `list_models`. Browsing model portfolios and constructing proposed allocations are among the capabilities that the listing describes for financial advisors.